Discovering recent and trending AI/ML research from Claude is one job handled by a set of Papers With Code MCP tools. The same set lets a user search papers and read them, follow a paper's lineage, locate related work, and browse organizations, conferences, methods and tasks. These tools come from pwc-mcp, one of the two components included in the Papers with Code plugin listed in the Claude marketplace.